Someone at a law firm's operations team began setting up the firm's email domain with its Claude Enterprise organization, and Hannah, an Owner, wants to know when that process was kicked off.

In Claude Enterprise audit logs, the start of domain capture appears as `org_domain_add_initiated`. This event lists no event info fields and has no entity type, so Hannah shouldn't expect the domain name in it. The general columns still help: `created_at` gives the time the log was written, and `actor_info` and `ip_address` describe the actor when available. The event was added on 2024-09-04.

To see the domain itself, she can look for `org_domain_verified`, which carries a `domain` field. Hannah exports the last 180 days of logs from Organization settings > Data and Privacy with the "Export logs" button.